When an organization provides access to Claude Code through an Anthropic Console API key, terminal sign-in takes two commands. The first places the key, shown here in shortened form as `sk-ant-…`, in an environment variable, and the second launches the tool:

```
export ANTHROPIC_API_KEY=sk-ant-…
claude
```

The order is export first, then `claude`. The variable that holds the key is named `ANTHROPIC_API_KEY`, and an administrator can confirm whether this is the right method.